`toolset_name` is a field on each `tool_use` block that Claude returns when calling the browser use tool through the Claude Messages API, and its value is `"browser"`. The block's `name` identifies the member tool, meaning the individual browser action such as `navigate`. One response can hold one or more of these blocks, and it ends with `stop_reason: "tool_use"`.

```json
{
  "type": "tool_use",
  "id": "toolu_01NRLabsLyVHZPKxbKvkfSMn",
  "name": "navigate",
  "toolset_name": "browser",
  "input": { "url": "https://example.com/docs" }
}
```